**Q: scANVI query model is trained. How do I get labels, plus a per-cell certainty number?**

Call `predict()` twice, as the scArches label-transfer workflow in the scvi-tools skill of Anthropic's bio-research plugin does. On the fine-tuned query model, `query_scanvi.predict()` returns the predicted cell type labels. Adding `soft=True` returns prediction probabilities instead, and the maximum of each row, taken with `.max(axis=1)`, serves as that cell's confidence score.

```python
predictions = query_scanvi.predict()
adata_query.obs["predicted_cell_type"] = predictions

soft_predictions = query_scanvi.predict(soft=True)
adata_query.obs["prediction_confidence"] = soft_predictions.max(axis=1)

adata_query.obsm["X_scANVI"] = query_scanvi.get_latent_representation()
```

The workflow also stores the latent representation of the query cells, under the key `obsm["X_scANVI"]`, and uses it to visualize the predictions.